**A conversation before an agency splits its clients into workspaces**

*Ines builds Claude API applications for several clients. Tomas administers their Claude Platform organization.*

**Ines:** If each client gets a workspace, meaning a separate compartment inside our organization, can client A's app read something that client B's app uploaded?

**Tomas:** Not from inside its own workspace. A request runs in exactly one workspace and can touch only what lives there. The exception is organization-level traffic, such as Admin API calls, which isn't tied to a single workspace.

**Ines:** Which things count as living in a workspace?

**Tomas:** Files that were created with the Files API, Message Batches submitted through the Batch API, and Skills made with the Skills API are all workspace-scoped. A batch started in A's workspace is out of reach for a request running in B's.

**Ines:** Both apps use the same long system prompt. Do they share a prompt cache?

**Tomas:** They don't. On the Claude API, and on some cloud platforms, prompt caches are kept apart by workspace, so A's cached prompt isn't available to B.

**Ines:** What decides where a given request runs?

**Tomas:** On the Claude API, it's the Developer API key: its type and its scope. A key scoped to one workspace stays in that workspace. With a key scoped to the organization, you send a workspace ID header on each request to pick the workspace.

**Ines:** One client wants to run on Claude Platform on AWS.

**Tomas:** Those key types don't apply there, or on Claude Models on Google Cloud (Anthropic managed). The request names its workspace. On AWS it goes in the `anthropic-workspace-id` header, and on Google Cloud it's part of the base URL. On Google Cloud, IAM roles cover every workspace in a project, so client separation depends on our app sending the right workspace ID.